**Accounting asked whether they can book our monthly Claude bill straight from the cost analytics API. Can they?**

They should use the invoice for billed amounts. The beta `GET /v1/organizations/analytics/cost` endpoint reports cost history, and its figures can differ from the bill.

Its `amount` field is the cost after discounts but before credits, and `list_amount` is the list price. Closed months can still be revised, so a number saved at month end may change afterward. A Priority Tier commitment fee isn't in this data at all.

If they use the endpoint for internal analysis, note the format: both fields are decimal strings in cents. A value of `"1250.5"` means 1,250.5 cents, about $12.51.